Suppose a team is cutting the cost of a Claude-powered app and one combination of model tier and effort level has just met the required eval score. Four things follow. That combination becomes the best answer so far (the incumbent, costing c*), the same tier's other effort levels leave the search, attention moves to the next model tier down, and only combinations projected to be cheaper than c* get tested from that point. This sequence is the pass rule of the model × effort staircase walk.